To predict the seat charge at a Claude Team plan renewal, count the seats on the plan when the new cycle begins and multiply by the monthly seat price. An organization billed annually multiplies by 12 as well, because it pays once a year. For example, ten seats cost ten times the monthly seat price with monthly billing, or 120 times that price with annual billing. For Team plans bought directly on the web, this start-of-cycle charge arrives as the subscription invoice, also called the renewal invoice.